**Claude returned nothing, so I skipped that response. Should I clean out the old wait answer when I add my result?**

I use async tools on the Claude Messages API and left an empty response out of `messages`. My last `user` message still holds the answer to Claude's `wait` call, which looks stale now that the real result has arrived.

**Answer:** Keep it. Because you omitted the response, your previous `user` message is still the end of the conversation, and the new `tool_result` goes into it. Add or replace only the block for the call that has news, and don't touch the message's other blocks. The answer to the wait tool, which Claude calls when it has nothing to do until a result arrives, records how that wait ended, so it belongs there even beside the new result.